**A coworker says our company already has self-hosted Managed Agents. Do I need to apply separately?**

Access to self-hosted Claude Managed Agents is held by a Claude Console organization. If you belong to an organization that already has it, sign in to the Claude Console at https://platform.claude.com and switch to that organization. Which organization is selected matters, so check it if you are a member of more than one. If none of your organizations has access yet, the route is to contact your Anthropic account team and request it from them.